**Controls for Claude Tag's unprompted replies**

Claude Tag offers three ways to change how much it replies on its own:

- Quiet a single thread.
- Turn unprompted replies off for a whole channel.
- Tell Claude which kinds of untagged messages to answer.

These controls concern replies to messages. A routine, meaning work that Claude does on a schedule rather than in reply to a message, is a separate thing and has its own controls.